When safety monitoring finds something in Claude Platform traffic, an Anthropic team can review it. That review is called Anthropic Human Review. An administrator who sees it off for a workspace may be looking at the result of Enterprise Frontier Safeguards (EFS), because enabling EFS turns the review off. New workspaces and existing workspaces are treated alike on this point.